The `settings` argument is mandatory on two Terraform resources for Claude Tag (beta API, Claude Enterprise organizations only): `anthropic_beta_claude_tag_slack_channel` and `anthropic_beta_claude_tag_slack_workspace`. On apply, Terraform clears any of `enabled`, `instructions`, `model`, `environment_id`, and `guest_policy` that `settings` doesn't contain. Each cleared setting is then inherited, and the old stored value can't be recovered.

```hcl
settings = {
  enabled = true
}
```

This configuration declares only `enabled`, so applying it clears the other four settings.